**`fallbackModel` doesn't merge across files**

`fallbackModel`, Claude Code's ordered list of backup models, differs from most array settings in that it does not merge across settings files. The highest-precedence file that defines it supplies the entire chain. With `["claude-sonnet-5"]` in the project file and `["claude-haiku-4-5"]` in the user file, the chain is `["claude-sonnet-5"]` only. Claude Code also keeps at most three distinct allowed models from the list and ignores the rest.